Log lines from a recycling company's Slack audit job are full of identifiers, and the on-call developer can't tell what each one points to. She wants to label them automatically.

The Claude Tag API (beta, Claude Enterprise organizations only) gives its own objects prefixed IDs:

| Prefix | Object |
|---|---|
| `slch_` | Channel |
| `slws_` | Workspace |
| `capp_` | Bundle, a named set of access such as connectors and repositories |
| `btgt_` | Bundle target, an attachment to a channel or workspace |

Slack's own IDs travel alongside them in the `slack` object:

```json
{
  "type": "slack_channel",
  "id": "slch_011CZkZmRt4vNq8sHbYw2KdX",
  "slack": {
    "workspace_id": "T01ABCD2EFG",
    "channel_id": "C05HJKL6MNP"
  }
}
```

The two families aren't interchangeable. A channel read takes the `slch_` ID, while List Slack Channels takes Slack's workspace ID from `slack.workspace_id`.